**We catch `UnexpectedStatusCodeException` to handle 413 and 409 responses from the Claude API in Java. That's still the right exception, isn't it?**

Not on version 3.5.0 or later. That release of the Anthropic Java SDK, dated 2026-11-04, added exception classes for HTTP statuses and for API error codes. Six statuses began throwing their own classes instead of `UnexpectedStatusCodeException`: 408, 409, 412, 413, 431 and 499.

Both of the statuses you handle are on that list, so review those catch blocks when you upgrade from an earlier version and update them for the new exceptions. The same release also gave `AnthropicServiceException` methods such as `errorCode()`, `type()` and `apiMessage()`, which let you read the details of a failed request directly from the exception.